**Tool removal while a call waits: timing of the close**

Tool removal, done by updating the agent's tools on the primary thread, closes a call to that tool that waits on you. This holds in Claude Managed Agents (beta) sessions with async tools. The script gets the error and continues, so the session can go `running` without any event from you. The close isn't always immediate: it can wait until the thread next runs, such as after your next `user.message`. A confirmation during that interval doesn't allow the call.